The database behind a classroom quiz tool gains a new row of long-lived credentials every time a teacher logs in with Claude. The developer has been appending them all and no longer knows which one to keep.

In Sign in with Claude (beta), these are refresh tokens, which get the app a new ID token without sending the user back to Claude. When **Offline access** is on in the app's **Permissions** tab and `offline_access` is in `scope`, the token response in Step 3 (the code exchange with `auth.claude.com`) adds a `refresh_token`. Keep it at that point. In Step 5, where the account is created or linked, store it with the user's `sub` in place of any earlier one. For the quiz tool, that means overwriting the teacher's previous token at sign-in.